Thinking blocks kept from earlier turns of a Claude Messages API conversation remain billable after `thinking.type` changes. They are charged as input, including when the new value is one that turns thinking off, such as `"disabled"` on Claude Opus 5 or `"between_tools"` on Claude Sonnet 5.5. The change itself belongs between turns and not inside a tool loop, and it also causes cached messages to miss.